The `/cold-start-interview` skill of the litigation-legal plugin instructs Claude to draw the practice profile only from the user's typed answers and the documents uploaded during the interview. Claude is told not to read `~/CLAUDE.md` or pull practice facts from ambient context, and the user is told that setup does not read personal Claude history or other conversations. If something relevant is already visible in the current conversation, such as a company or matter mentioned earlier, Claude is to ask before using it.